A regional sales manager has a page of rough notes from a quarterly review and must turn them into a slide deck for Monday, plus a short post announcing the results on social media. She already drafts her notes in Claude and would rather not copy them into a separate design tool.

The Claude marketplace on claude.com lists a plugin for this kind of job: Gamma. Its listing carries the tagline "Create presentations, docs, socials, and sites with AI" and says it turns ideas into presentations, documents, social media posts and websites directly from Claude. Both her deck and her post fall within those four formats. To start, she opens the Gamma page in the Claude marketplace and uses its "Add to Claude" link, which opens in a new tab.